**Enforcing a convention with a Redocly CLI lint rule**

When a user wants a convention enforced in an API description, Claude can implement it as a Redocly CLI lint rule, placed in a custom plugin or in the user's `redocly.yaml`. Six description types are covered: OpenAPI, AsyncAPI, Arazzo, Overlay, OpenRPC and GraphQL. The skill that does this is `redocly-lint-rules`, which comes with the Redocly plugin listed in the Claude marketplace.